**Q: When the claude-for-legal investigation skill notes missing evidence, it also records where to go get it, doesn't it?**

Yes, the `source_to_obtain` field does that. The internal-investigation skill in Anthropic's employment-legal plugin records each evidentiary gap, meaning a document or source that should exist but hasn't been found, with six fields. Besides an ID and a description, it notes which log entry or account raised the gap, where to obtain the item, a priority of high, medium or low, and a status that starts as open:

```yaml
- gap_id: [auto-increment]
  description: "[what document/source should exist but hasn't been found]"
  identified_from: "[which log entry or account raised this]"
  source_to_obtain: "[where to get it]"
  priority: [high / medium / low]
  status: open
```